An extraction pipeline on the Claude API asks for one output format on its early turns and a different one later in the same conversation. The later request does not get the expected cache read, because a change of format in structured outputs invalidates that conversation's cache. The same outcome follows from altering `effort`, `speed`, or the thinking configuration, and from editing a tool definition or the system prompt. All of these count as cache-invalidating changes in Claude prompt caching.